**Running a Claude managed agent under an AWS IAM role**

To have an agent run as an AWS IAM role principal, a developer supplies that role's ARN when creating the agent in Claude Managed Agents (beta, `POST /v1/agents`, beta header value `managed-agents-2026-04-01`). A valid ARN contains a 12-digit account ID followed by `:role/` and the role name, stays within 2048 characters, and satisfies this regular expression:

```
^arn:aws(-[a-z]+)*:iam::[0-9]{12}:role/[\w+=,.@/-]+$
```

An account ID with fewer or more than 12 digits fails the pattern. The field that holds the ARN is `role_arn`, placed inside `execution_identity` next to `"type": "aws_role"`.